"List SMS campaigns" and "Get an SMS campaign" are two Zoom Phone API endpoints that take different read scopes. According to the granular scopes reference in the Zoom plugin (anthropics/knowledge-work-plugins), which pairs each Zoom endpoint with its OAuth scopes, the list endpoint uses a `list_sms_campaigns` resource and the single-campaign endpoint uses `sms_campaign`. Both are given in an `:admin` form and a `:master` form.

```
List SMS campaigns
  phone:read:list_sms_campaigns:admin
  phone:read:list_sms_campaigns:master
Get an SMS campaign
  phone:read:sms_campaign:admin
  phone:read:sms_campaign:master
```